**Pause Deployment endpoint (Claude API, Managed Agents beta)**

Pause Deployment is the Claude API endpoint that pauses a deployment in the Managed Agents beta. A deployment is a configured instance of an agent, set up to run autonomously. The endpoint is called with an HTTP POST to this path:

```
POST /v1/deployments/{deployment_id}/pause
```

Its one path parameter is `deployment_id`, a string holding the unique identifier of the deployment that should be paused.